To detect that Claude ran out of web searches in a Messages API turn, an application has to look in the place that matches the caller. When searches run from code execution, the sign is a code execution run that ended with an error. When Claude calls web search directly, the sign is an error in the `web_search_tool_result` carrying the code `max_uses_exceeded`. Both outcomes come from going over the tool's `max_uses` cap on searches per turn.